**I figured plugins sync both ways between Claude Code and my claude.ai account. Why isn't the one I installed in the terminal showing up on claude.ai?**

The sync runs in one direction only. Plugins you install with `/plugin` or `claude plugin install` stay on that machine and aren't added to your claude.ai account. What travels the other way is every plugin you turn on for your claude.ai account, plus every plugin your organization turns on for its members. The account is a separate source of plugins, alongside the marketplaces you install from. In a terminal session those plugins sync in the background each time you start Claude Code while signed in with that account, and in Cowork sessions they download when the session starts.